A table on a pitch deck slide should span the full width of the area set aside for it, so that it is not left floating in white space. Within it, numbers are either centered or right-aligned, words are aligned left along with their header, and every header follows the alignment of the content beneath it. These points belong to the table structure guidelines in `formatting-standards.md`, a reference of the pitch-deck skill in Anthropic's Pitch Agent plugin.